AI Fluency for Scientists (beta) on Claude Academy has learners build their own benchmark in the section "Set benchmarks for the progress that matters to you". The course's reasoning is that new models come out often and their public scores say little about a scientist's own work. With a personal benchmark, a learner can tell in minutes whether a new model is better at their tasks.